advanced-plugin.md is the enterprise-grade example among the three complete plugin examples in plugin-dev's plugin-structure skill for Claude Code. It demonstrates multi-level organization, integration with MCP (Model Context Protocol) servers, shared libraries and configuration management. Security automation and monitoring integration are covered in the same example, which sits beside minimal-plugin.md and standard-plugin.md.